**Q: Doesn't old stuff drop out of an agent's context on its own once Claude is done with it?**

No. Without context management, an agent's context never shrinks. The baseline run in the Claude Cookbook context engineering notebook (March 20, 2026) had none configured, and its context rose on every turn: 1,058, then 166,043, 168,242, 332,821 and finally 335,279 tokens. The final context equaled the peak, and zero context events fired, meaning no clearing or compaction took place.

Those counts include cached tokens. If you track only `usage.input_tokens`, which excludes cached tokens, you may see dips that are merely cache hits. To reduce context, configure compaction, which distills the window into a summary, or tool-result clearing, which drops old, re-fetchable tool results. Both have first-party Claude API support.